**My finished `regulatory-legal` config is still sitting in the old plugin cache folder. Am I right that setup will carry it over for me?**

Yes, provided it is complete and nothing exists yet at the config path. The `cold-start-interview` skill of the `regulatory-legal` plugin (anthropics/claude-for-legal) looks for a populated CLAUDE.md, meaning one with no `[PLACEHOLDER]` markers, at the old cache location:

```
~/.claude/plugins/cache/claude-for-legal/regulatory-legal/*/CLAUDE.md
```

If one is there and the config path `~/.claude/plugins/config/claude-for-legal/regulatory-legal/CLAUDE.md` has no file, the skill tells Claude to copy it to the config path and let you know what was migrated.